# Claude Platform and Its Starting Courses

Claude Platform is what Anthropic offers to developers who want Claude inside their own products. It takes a developer from a first call all the way to production, and three things are named along that path: the API, Claude Console, and MCP, the Model Context Protocol.

Claude Academy has a page for this product at academy.claude.com/products/platform. Under the heading "Start here", the page recommends three courses:

1. Claude Platform 101
2. Building with the Claude API
3. Introduction to Model Context Protocol

The first two differ greatly in size. Claude Platform 101 starts at the first API call and teaches building on the Claude Platform, with the aim that Claude can become part of the learner's product. It contains 13 lessons and 1 quiz, and the estimated time is about 1.5 hours.

Building with the Claude API is the broad course. It treats the full spectrum of working with Anthropic models through the Claude API, and its topics are prompting, tool use, RAG (retrieval-augmented generation), agents, MCP, and production patterns. With 67 lessons and 8 quizzes, it takes about 9 hours, six times as long as Claude Platform 101.

The two courses correspond to the way Claude Platform is described. The "first call" end of the path is where Claude Platform 101 begins, and the "production" end appears among the subjects of Building with the Claude API as production patterns. A developer who completes both works through 80 lessons and 9 quizzes in roughly 10.5 hours.